`legal-builder-hub` is the plugin in Anthropic's Claude for Legal repository that provides community skill discovery and install with a trust gate. Its Skill Registry Browser searches watched registries for community legal skills. Skill Installer installs a community skill with trust checks and skills-QA. Skill QA evaluates a skill against the Legal Skill Design Framework. The three commands are:

```
/legal-builder-hub:registry-browser
/legal-builder-hub:skill-installer
/legal-builder-hub:skills-qa
```